`ClaudeSDKClient` is the class in Claude's Python Agent SDK to prefer over the `query()` function in two situations. The first is an interactive application, such as a chat interface. The second is any program whose next action depends on Claude's response. The class is built for continuous conversations, while `query()` is meant for one-off tasks.